An Owner in a Claude Enterprise organization who opens Organization settings > API and finds no switch for the Compliance API is seeing expected behavior. The toggle is hidden from Owners because turning this API on or off is reserved for the Primary Owner. For Admins, the whole page is hidden. The Compliance API is the interface organizations use to monitor and audit Claude usage with their own tools.